A committee member who votes on several acquisitions each month asks how much she can learn from the opening page of a deal paper before reading the rest. For memos drafted with the ic-memo skill from Anthropic's `anthropics/financial-services` repository, the answer lies in section I, the Executive Summary, which the format sets at 1 page.

That page of the investment committee memo gives the company description, the deal rationale and the key terms. It also states the recommendation together with the headline returns, and it lists the top 3 risks with their mitigants, meaning the factors that reduce each risk. She can therefore see the proposed call, the returns and the leading concerns on the first page, while the ranked list of key risks comes later in section VIII, Risk Factors.